Up to 10x more capacity is what Anthropic says a Claude Project can gain when its uploaded knowledge approaches context limits. A Project is a self-contained workspace whose uploads are shared with every chat inside it. The mechanism Claude switches on to provide the extra room is Retrieval Augmented Generation (RAG) mode, as described in Anthropic's guide "Skills explained," dated March 5, 2026.